Every week a marketing lead approves the same kind of status post to her team's chat, and she would rather grant that permission once. She also wants to be sure that doing so won't let her AI agent spend money or erase things unasked. Claude Duet, Anthropic's proactive agent for work, accepts a standing rule, which is an instruction that keeps applying so the agent doesn't have to ask each time. Anthropic's example matches her case: letting Claude Duet post updates in a particular Slack channel without asking first. Higher-risk actions are handled differently. As of the December 10, 2026 release, Claude Duet is still designed to ask for approval before actions like payments and deletions. She can also continue to leave feedback in the chat to help improve it.